**Does a null `cache_miss_reason` mean my prompt cache hit fully?**

I'm using diagnostics on the beta Messages API. The `diagnostics` object came back, but `cache_miss_reason` inside it is `null`, so I've been counting those as clean cache hits. That's right, isn't it?

**Answer:** No, that value means the diagnosis is still pending. The field `diagnostics.cache_miss_reason` explains why the prompt cache could not fully reuse the prefix from an earlier request, the one identified by `diagnostics.previous_message_id`. The API does this comparison in the background, and when the response is serialized before the comparison completes, `cache_miss_reason` is `null`. Record those responses as undiagnosed. The case of no detected divergence looks different: the request supplied `diagnostics`, and the whole `diagnostics` field of the response is `null`.